Two engineers on a travel-planning chatbot disagree about whether special rules apply to their long conversations. One sends the whole history off to be summarized and starts fresh. The other leaves the last three exchanges out of the summary so they stay word for word.

With Claude API compaction (beta, header `compact-2026-09-04`), the turns that follow the compaction block are called kept turns. They are either recent turns left out of the compaction request, or turns that arrived while the API was writing the summary in the background. The rules for keeping their thinking valid matter only when two things are true: the app sends thinking blocks back to a model with preserved thinking, such as claude-sonnet-5-6, and it keeps turns after the block, after its own summary or after a cut. The first engineer can ignore those rules. The second must follow them if thinking blocks go back.